To learn how a campaign or a journey performed, a marketer can ask Claude or another AI assistant connected to an Attentive account. The query works with the metrics available for that account. This is the reporting feature of the Attentive MCP server, the Claude marketplace plugin whose listing says marketers can analyze messaging programs, as well as build and launch them, in plain language.